`mcpResourceToFile()` converts a resource read from a Model Context Protocol (MCP) server into the `file` argument of `anthropic.files.upload()`. The Anthropic TypeScript SDK exports this beta helper from `@anthropic-ai/sdk/helpers/beta/mcp`. It accepts any MIME type. Its sibling `mcpResourceToContent()`, which builds message content, is stricter and throws `UnsupportedMCPValueError` for a MIME type that the Claude API doesn't support.

```typescript
const fileResource = await mcpClient.readResource({ uri: "file:///path/to/data.json" });
await anthropic.files.upload({ file: mcpResourceToFile(fileResource) });
```